**Isn't support chat a single job? I planned to write one "be a helpful agent" prompt for Claude and test it with a few questions.**

It looks like one job, but Anthropic's customer support guide for Claude Platform treats it as several tasks wrapped in a single interaction, ranging from question answering to information retrieval to taking action on requests. Before building, break your ideal customer interaction into every task Claude should be able to perform. With that list you can prompt and evaluate Claude on each task, and you see the range of interactions your test cases must account for. Some teams find it helpful to draw an interaction flowchart showing the points where a conversation can turn depending on what the user requests.